Every step ran cleanly when a sports statistics company's engineer rehearsed connecting claude.ai to a private match data server. A manager now asks whether following the steps as written means that the deployment fits the company's own security rules.

It doesn't settle that question. The Helm chart steps for an MCP tunnel in Claude Enterprise produce a reference deployment, and adapting it to your organization's security requirements is your responsibility. Several points deserve a look. The proxy doesn't authenticate its caller, so any process that reaches it can reach your MCP servers. The chart's NetworkPolicy blocks ingress to the pods only if the cluster's network plugin enforces it. An `allowed_ips` list under `upstream` should hold the narrowest IPv4 ranges that cover your routed servers. Rendering the chart with `helm template` lets you review the manifests before installing.